Two interns are stuck on the same Zoom chat project. One can sign in but cannot send a message. The other gets a good response from the command line, while the same call fails on the web page.

Both symptoms appear in the fast decision tree of the Team Chat runbook, part of the partner-built Zoom plugin in the anthropics/knowledge-work-plugins repository:

- **OAuth works but sends fail:** wrong scopes or an app type mismatch.
- **Works by curl but fails in browser:** a blocked client or cached old JavaScript.

The first intern reviews the app's scopes and checks its type, which is either user (Team Chat API) or bot (Chatbot API). The second looks at the browser, checking whether an extension, ad blocker or privacy filter is stopping the request and whether the page is running old cached JavaScript.